**Q: I've always believed the most detailed, step-by-step prompt gets the best result from Claude. Am I losing anything by spelling out every step?**

You may be losing a better method. When you give Claude steps, it does the job the way you would, so what comes back is your own method, done faster. When you give Claude the outcome you want, together with a clear picture of success, it can choose a method you might not have thought of.

The Claude Academy course AI Fluency for Scientists (beta) teaches this distinction and adds that neither way is always better. Steps remain the right choice when the method matters, such as a protocol that must be the same every time.